`oauth_scope` on a Workload Identity Federation rule is the setting to inspect when the token exchange works but a later Claude API request returns 403. That status means the minted token, the short-lived Anthropic token produced by the exchange, has a scope that does not grant access to the endpoint being called. Compare the rule's value with the available OAuth scopes.